**Why two Claude accounts may see usage counted differently**

Two people on the same Claude plan may find that their usage is measured in slightly different ways. One possible reason is the ongoing transition to the unified Claude experience, in which chat and Claude Cowork share a conversation: during that move, accounts that have it and accounts that don't may be measured a little differently. A message box that still shows both **Chat** and **Cowork** options means the account hasn't been switched over. On Team and Enterprise plans, an Owner can say whether **Chat and Cowork unified** is on.